**Beta headers on C# Models calls: change the `using` line too**

Sending beta headers with a Models request in the Claude C# SDK for API version `2026-10-21` takes a different accessor and a different namespace, while the class name stays as it was. The `ModelListParams` and `ModelRetrieveParams` found in `Anthropic.Models.Models` have no `Betas` anymore. Call `client.Beta.Models` and take the params classes from `Anthropic.Models.Beta.Models`:

```csharp
using Anthropic.Models.Beta.Models;

var page = await client.Beta.Models.List(new ModelListParams { Betas = [beta] });
```